Pricing, model behavior, and the Claude Code harness are the three areas Anthropic named when it explained why long sessions that carry a lot of context have become cheaper to run. Anthropic set out these three changes in its article "Coding sessions are longer and use more context. Claude Opus 5.5 is built with that in mind," as the reasons Claude Opus 5.5 is cost effective for that style of coding work.